While cleaning up the wording on a set of toy listings, a store operator wonders whether the same sweep can also lower a few prices and correct the stock counts. The catalog-listings skill of the merchant agent, in Anthropic's anthropics/commerce-agents repository, draws a line here. The skill handles listing content such as titles, descriptions, attributes and categories, and it says that price and stock values belong to the pricing and inventory flows. Those two requests are therefore not part of the content fix.

The skill names a second kind of field that a content edit does not change. A protected field, with a compliance note and a tax category as its examples, is one that the guardrail holds back. Both limits appear in the skill's rules for bulk fixes across many listings.